Suppose a script archives a Claude Managed Agents memory store on Amazon Bedrock and then sends the same request a second time. The second call modifies nothing: the store, a named container for agent memories, comes back exactly as it was. This is the defined behavior of the beta Archive a Memory Store endpoint (`POST /anthropic/v1/memory_stores/{memory_store_id}/archive`) for a store that has been archived before. Repeating the call does not reverse the archiving, which is permanent.